**I think of "code execution" as running a snippet and printing the output. Can Claude also write a script to disk, fix a line in it and rerun it from a shell?**

Yes. Declaring the Claude API's code execution tool brings two capabilities with it, and Claude gets both automatically:

- `text_editor_code_execution` creates, views and edits files.
- `bash_code_execution` runs shell commands.

In your scenario, Claude can create the script with the editor capability, run it with the shell capability, then edit the faulty line and run it again, all inside the sandboxed container. The single declaration below is the only thing you put in `tools` for this:

```json
{
  "type": "code_execution_20260120",
  "name": "code_execution"
}
```